**Q: My understanding is that the Linear plugin for Claude Code is read-only, so it can look up tickets but can't file or change anything. Is that correct?**

No, the Linear plugin writes to Linear as well as reading from it. Its listing in the Claude plugin marketplace names four things you can do directly from Claude Code: file bugs, track feature requests, update project statuses and query your issue backlog. Filing a bug adds an issue to Linear, and updating a project status changes what Linear records, so the plugin goes beyond lookups. Querying the backlog is the reading side. As an example of filing, the listing suggests the prompt "create a Linear issue for this bug".